**Storing a key that travels in `X-Api-Key`**

Suppose an API expects its key in an `X-Api-Key` header, and you hold the Admin or User role on a Team or Enterprise plan. To let Claude Code cloud sessions call it, open the **Network secrets** row of your own cloud environment and start a new secret. Enter the API's host in **Host**, choose **Token** as the **Secret type**, paste the key into **Token**, and set **Header** to `X-Api-Key`, since it differs from `Authorization`. The other type offered is **Username and password**. The button that opens the form and the one that saves it are both labeled **Add secret**.